The value `2026-10-21` shows up in each of Anthropic's example requests for deleting an external key config, whether the call goes to the Claude API directly, to Claude Platform on AWS, or to Google Cloud (Anthropic managed). In all three it is sent as `anthropic-version: 2026-10-21`. Delete External Key doesn't require this header: `anthropic-version` is defined there as an optional string.